**Admin UI of the Claude apps gateway**

The admin UI for the Claude apps gateway, the self-hosted service between Claude Code clients and a model provider, covers spend limits only. The gateway supports those limits per user and per group. Members of `admin.admin_groups` can manage them in Claude Desktop 4.23118.0 or later, connected to the gateway. All other configuration lives in the YAML file, `gateway.yaml`, and changing it requires a redeploy.